`refresh.token_endpoint` is the address Anthropic uses to auto-refresh an `mcp_oauth` vault credential in Claude Managed Agents (beta), but only after you have supplied the starting tokens. Getting the initial access token and refresh token is the developer's task, and the method depends on the MCP server, so consult that server's documentation. Store both tokens in a vault credential, and Anthropic handles refreshing from there.